An account manager at a marketing agency can see some client websites in Savri, the web analytics platform. Before connecting Claude, she has two questions. Will Claude see sites that she herself cannot open? And does letting it read numbers also let it change things?

Savri's listing in the Claude marketplace answers both for the Savri Claude Connector. Claude only accesses the sites that the user already has access to in Savri, so its reach matches hers. Read and write scopes, the permissions for viewing data and for changing it, are granted separately at consent time. The distinction matters because the connector's 15 tools do both kinds of work: some read traffic data such as visitors and referrers, while others create or delete conversion goals and funnels.